# Worked Example: Restricting Claude Desktop Logins on Managed Macs

Priya administers Macs for a company on the Enterprise plan that has two Claude organizations, one for engineering and one for sales. She has configured Claude Desktop through Organization settings (beta) and updated every Mac to version 4.29.0 or later, as those controls require. Then she notices that the controls travel with the account: someone signed in with a personal account isn't covered by them.

To block other accounts before anyone signs in, she sets the `forceLoginOrgUUID` policy key through MDM. The key, open to Team and Enterprise administrators, makes login fail unless the account belongs to a listed organization.

**Editing the profile.** In the configuration profile for the `com.anthropic.claudefordesktop` domain, she adds the key as a string whose content is the JSON text of both UUIDs:

```xml
<key>forceLoginOrgUUID</key>
<string>["<uuid-1>","<uuid-2>"]</string>
```

**Applying it.** She deploys the profile to a test Mac where Claude Desktop is already running. Since the app reads this setting at launch, she quits it and opens it again.

**Checking it.** From the menu she selects Help > Troubleshooting > Generate Diagnostic Report, which lets her check the `forceLoginOrgUUID` value that the app read. It matches the array in her profile.

**Outcome.** An engineering account and a sales account can each log in, with neither organization pre-selected. An account that belongs to neither fails to log in. If a third UUID joins the array later, each Mac's app must again be quit and reopened.